# How to set up a site-builder assistant on Claude Opus 4.8

A site-builder assistant takes a customer's brief, writes copy and generates pages. These steps configure one that runs on Claude Opus 4.8.

**1. Choose a route away from the default design.** Claude Opus 4.8 has a persistent house style, and two routes leave it reliably. Customers who already have colors and fonts can supply a concrete alternative, which the model follows precisely. Customers without a spec can review options before anything is built, which gives them control.

**2. Write the proposal step.** If the builder previously depended on `temperature` for design variety, this step replaces it and yields meaningfully different directions across runs:

```text
Before building, propose 4 distinct visual directions tailored to this brief (each as: bg hex / accent hex / typeface — one-line rationale). Ask the user to pick one, then implement only that direction.
```

**3. Add a short guard against generic design.** Users call such output "AI slop." The following block works well together with either route from step 1:

```text
<frontend_aesthetics>
NEVER use generic AI-generated aesthetics like overused font families (Inter, Roboto, Arial, system fonts), cliched color schemes (particularly purple gradients on white or dark backgrounds), predictable layouts and component patterns, and cookie-cutter design that lacks context-specific character. Use unique fonts, cohesive colors and themes, and animations for effects and micro-interactions.
</frontend_aesthetics>
```

**4. Recheck the written voice.** Long-form prose style might shift with any new model, Claude Opus 4.8 included. If the builder promises customers a specific voice for longer text such as articles or about pages, re-evaluate its style prompts against what Claude Opus 4.8 writes by default.